**Listing the run and grade scripts, then approving them**

An eval for a Claude-powered app might consist of `eval/run-eval.mjs` and `eval/grade.mjs`. In a `/claude-api hillclimb` loop these harness files are named in the state file `_state.json`:

```json
"harness_paths": ["eval/run-eval.mjs", "eval/grade.mjs"],
"harness_sha": "...written by the runner on --approve-harness; never edit by hand..."
```

Invoking the eval runner with `--approve-harness` is what fills in the second line. No person types or corrects that value, since writing it is reserved for the runner. The runner-owned field is `harness_sha`.